A grant-writing assistant for nonprofits began throwing errors from its tool runner months ago, and the maintainer pinned an old SDK version to silence them. Now planning the move to Claude API version `2026-10-21`, she wonders whether some intermediate release still supports the setting that summarized long conversations on the client.

That setting, client-side compaction, had stopped working before it was removed. In TypeScript SDK v0.129.0, passing `compactionControl` threw an `AnthropicError`. In Ruby SDK v1.74.0, passing `compaction_control:` raised an `ArgumentError`. The SDK versions for `2026-10-21` drop the option entirely.

The replacement is server-side compaction, which summarizes inside the API. Delete the old option, add `betas: ["compact-2026-01-12"]`, and put an edit of type `compact_20260112` in `context_management`, with an `input_tokens` trigger of at least 50,000 tokens.